During code review, Hannah flags a teammate's Model Context Protocol (MCP) server for closing the stream before answering a request. She quotes a rule she remembers: "The server SHOULD NOT close the SSE stream before sending the JSON-RPC response for the received JSON-RPC request."

SEP-1699, created on 2025-10-22, replaced that sentence in the Streamable HTTP transport spec. The new text reads: "The server MAY close the connection before sending the JSON-RPC response if it has sent an SSE event with an event ID to the client." SSE here means server-sent events. The review question therefore shifts to whether the server sent an event with an ID before closing. If it did, the early close matches the accepted design. SEP-1699 is Final and does not reflect later changes, so Hannah confirms against the current MCP specification.